Claude Fable 5 has noticeably higher bug-finding recall than Claude Opus 4.8 in code review and debugging, where recall refers to the share of existing bugs that get found. The gain includes searching across code bases and through repository history. One condition applies: the comparison holds outside the cybersecurity domains covered by the safety classifiers that Claude Fable 5 runs.